In a TypeScript lost-and-found app for a train network, each Claude reply goes through `JSON.parse` and a hopeful cast. The developer already has the record written as plain JSON schema and would like the editor to know the fields.

The TypeScript SDK's `jsonSchemaOutputFormat` helper passes a raw schema to Claude's structured outputs, which make the response follow that schema. It is used with `client.messages.parse()`:

```typescript
import { jsonSchemaOutputFormat } from "@anthropic-ai/sdk/helpers/json-schema";

const client = new Anthropic();
const response = await client.messages.parse({
  model: "claude-opus-5-6",
  max_tokens: 1024,
  messages: [{ role: "user", content: "I left a green scarf at Elm Street." }],
  output_config: {
    format: jsonSchemaOutputFormat({
      type: "object",
      properties: { item: { type: "string" }, station: { type: "string" } },
      required: ["item", "station"],
      additionalProperties: false
    } as const)
  }
});
```

Because the schema is declared inline with `as const`, `response.parsed_output` is typed as `{ item: string; station: string } | null`. An imported or generated schema yields `unknown` instead.